Organizations often want different Claude Desktop settings for different people: per-region profiles pointing at different inference endpoints, or a looser profile for an engineering pilot beside a tighter one for everyone else. Each profile is exported separately and then assigned in the MDM to the corresponding device or user group. To keep them apart, the configuration window stores multiple named configurations, with **Apply Changes** and **Export** working on the one chosen in its top-right picker.